A clinic manager in a town with no reliable internet has this month's totals in a spreadsheet and has never written code. How could she see them as charts? In the International Rescue Committee's (IRC) workflow, she would use the HTML dashboard that the IRC built with Claude Enterprise. Kristy Crabtree, the IRC's global lead of technology for programs, called it "a super light file" that she can send to a facility manager. The manager takes the facility's Excel file and drags and drops it into the dashboard locally. That step needs no connectivity and no coding. Staff load aggregate facility data, meaning totals, not individual patient records. The data is not sent externally, and it is not stored on Claude's servers.